A used-bookstore chain tidies its naming conventions and wants the agent's stored catalog key exposed under a different variable name. The developer looks for a way to edit the name in place and finds none.

In Claude Managed Agents (beta), a vault credential is a third-party secret registered for an end user, and four of its fields are structural: `mcp_server_url`, `secret_name`, `token_endpoint` and `client_id`. They lock at creation, so an update cannot change them. Renaming the variable means changing `secret_name`, which falls under this rule.

The fix has two steps: archive the old credential, then create a new one with the desired value.

```
POST /v1/vaults/{id}/credentials/{cred_id}/archive
```

Archiving purges the secret payload, so the developer needs the secret at hand for the new credential. The archived credential's key (`secret_name` or `mcp_server_url`) stays visible and is freed for a replacement.